Four lines is all that an incident receives in an oncall handoff report, and an incident that needs a fifth should be given a postmortem instead of more space. Only two things make an event an incident for this purpose: a high-urgency page or a formal declaration. Qualifying events appear one block apiece, with the most recent at the top. Those limits govern the Incidents section in the template for `oncall-handoff`, a skill in Anthropic's claude-tag-oncall plugin.